/loop, the Claude-powered site intelligence platform from Presien, runs continuously, 24 hours a day, and reviews events as they happen. According to Anthropic's case study, critical detections trigger immediate attention while the others are queued for morning review. As a result, the analysis is ready by the time the safety manager starts the day.